After an hour of answering Claude's questions about shipment tables, a logistics analyst has a new reference file describing that area of her warehouse. She wonders what still has to happen before her company's analysis skill actually includes it.

Step 4 of Iteration Mode in the data-context-extractor skill, called "Update and Repackage," covers the rest. This skill belongs to the data plugin in Anthropic's anthropics/knowledge-work-plugins repository, and Iteration Mode is how it improves an existing skill. The final step tells Claude to:

1. Add the new reference file.
2. Update the "Knowledge Base Navigation" section of SKILL.md to include the new domain.
3. Repackage the skill.
4. Present the updated skill to the user.

The second item lines up with the skill's Quality Checklist, which asks Claude to verify that reference files are linked from the SKILL.md navigation section.